Agent-loop efficiency is a latency lever for multi-turn agents built on the Claude API, and it has two aims: fewer model calls, and calls that overlap. It matters because each call pays its own time to first token (TTFT), the delay before the model's first output token arrives. As a result, the count of calls is often the dominant term in an agent's latency.